**Does Anthropic learn anything when our people connect Slack in Claude Desktop on third-party (3P)?**

It can, depending on which Slack app they sign in through. If users sign in through Anthropic's Slack app, as they also do with Slack's own plugin for Claude, Slack notifies Anthropic when a user's sign-in is revoked or when a workspace removes the app. The notice names the workspace and the user.

To avoid these notices, enter the client ID of your own Slack app in the connector's entry, and do it before users sign in. With either app, the connection from the device to Slack doesn't go through Anthropic, while messages that Claude reads or writes go to your inference provider as part of the conversation.